**Keyboard shortcuts for the `/workflows` and `/mcp` lists?**

Claude Code 2.1.281 (September 23, 2026) brought both lists in line with its other lists. After that release, `/workflows` and `/mcp` worked as follows:

- They paged with PgUp/PgDn and Home/End.
- They accepted j/k and the mouse.
- Their arrows followed rebinds of `select:previous` and `select:next`, so custom bindings for those two actions carried over.

One key was specific to `/workflows`: pressing `x` stopped the run that the pointer was on. Check which row the pointer marks before you press it, since that is the run that stops. If these keys do nothing for you, run `claude --version` and confirm 2.1.281 or later.